**Steering from your phone after moving a cloud session to the terminal**

After you teleport a Claude Code cloud session and carry on working locally, the cloud session shown in the Claude mobile app or on claude.ai won't reflect what you add. The terminal is working on a separate copy, and that progress remains on your machine. If you still want to direct the work from a phone, the local session needs Remote Control, which you start there by entering `/remote-control`.